Backstage at a touring theater company, the lighting technician automates everything with shell scripts on a laptop that has no Anthropic SDK installed. She wants those scripts to set up, inspect and edit the cue notes her agent carries between sessions.

Claude Managed Agents memory stores, which hold small text documents called memories, are reachable over raw HTTP under the base path `/v1/memory_stores`:

```
POST   /v1/memory_stores
GET    /v1/memory_stores/{memory_store_id}/memories
GET    /v1/memory_stores/{memory_store_id}/memory_versions
POST   /v1/memory_stores/{memory_store_id}/memories/{memory_id}
```

The first creates a store. The two `GET` requests list memories and memory versions, the immutable snapshots made by each change. The last targets one memory by ID. From a terminal, the CLI equivalent is `ant beta:memory-stores ...`.

The feature is a public beta under the `agent-memory-2026-07-22` beta header. Leave `managed-agents-2026-04-01` off memory store requests, since sending both headers returns a 400.